`policy_advisor.md` is NVIDIA OpenShell's policy advisor guide, kept in the GitHub repository anthropics/claude-quickstarts under `managed-agents/self-hosted-sandboxes/openshell-policy/sandbox/openshell-skills/`. The copy is unmodified from OpenShell v0.1.2 and is licensed under the Apache License 2.0. An agent in an OpenShell sandbox is meant to use it when OpenShell blocks a network request and the response or the logs say `policy_denied`.